After testing a new export tool, Farida, a developer at a retail chain on Claude Enterprise, looked for traces of her test runs. She had downloaded a dozen company-wide plugins, found nothing about them on the Compliance API activity feed, and started debugging her feed reader.

Her reader is probably fine. Downloads of organization-owned plugins through the Download Plugin Version Archive endpoint of Anthropic's Plugins API (`GET /v1/organizations/plugins/{plugin_id}/versions/{version}/content`) are not recorded on the activity feed at all. The `claude_plugin_archive_accessed` event applies to plugins from members' personal marketplaces, and even those are recorded only while activity events are captured for the plugin's organization, with no guarantee of a record.

To confirm that her tool fetched an organization-owned plugin, Farida has to check the `.zip` files it saved or its own logs.